# Threat model: prompt injection that outlives the session

**System.** An inbox assistant built on Claude Managed Agents, running on the Claude API in a cloud environment, with memory stores (beta) attached. A memory store is a persistent set of text documents mounted under `/mnt/memory/`.

**Threat.** The agent handles untrusted input, which can mean user-supplied prompts, fetched web content or third-party tool output. If an injection succeeds, the agent may save malicious text to a writable store. Future sessions then load that text as trusted memory.

**Aggravating factor.** Stores attach as `read_write` unless the request says otherwise.

**Prevention.** Give `access` the value `read_only` for reference material, shared lookups and any other store the agent doesn't have to edit. Enforcement happens in the filesystem, where such a mount refuses writes. The agent also can't leave files beside the mounts: the sandbox mounts `/mnt/memory/` itself read-only, so a write there outside a store's mount path fails.

**Observation.** Memory access goes through the standard agent toolset and shows up in the session's event stream as regular `agent.tool_use` and `agent.tool_result` events. This model assumes a mounted directory. On Amazon Bedrock the agent uses service-run memory tools instead.

**Review and repair.** Stores that must stay writable can be inspected and corrected directly through the API, the same route used to seed a store before any session starts. This Python call begins a review:

```python
page = client.beta.memory_stores.memories.list(
    store.id,
    path_prefix="/",
)
for item in page.data:
    print(item.type, item.path)
```

Items arrive in `page.data` with a `type` and a `path`, in a stable order that the server defines.